**First time deploying the Claude Office add-in. The manifest seems to be one file for everybody, so how would different people get different provider keys or skills?**

Use a bootstrap endpoint, which is an HTTPS service that you host yourself. Put its address in the `bootstrap_url` manifest key. At startup the add-in fetches per-user JSON from it, which can carry provider keys, `mcp_servers` and `skills`, and the response overrides the manifest's values for that user. The add-in fetches the URL exactly as written. In the `claude-for-msft-365-install` plugin, the `bootstrap` command document describes the request/response contract, JWT validation and handler scaffolding.